An operations lead at a brokerage wants to find where the layout and length of each kind of company profile are decided, so that she can check them against her firm's templates. In the tear-sheet skill of the S&P Global plugin (anthropics/financial-services), those details live in one reference file per audience, inside the skill's directory. Step 2 of the workflow has Claude read the file that matches the chosen audience:

- Equity Research: `references/equity-research.md`
- IB / M&A: `references/ib-ma.md`
- Corp Dev: `references/corp-dev.md`
- Sales / BD: `references/sales-bd.md`

Each file defines four things: the sections of the document, a query plan describing what data to retrieve, formatting guidance, and page length defaults. For a banker's profile she would therefore open `references/ib-ma.md`, and for a client-meeting briefing `references/sales-bd.md`.